An IAM assumed role for Claude in Amazon Bedrock is configured by an administrator, who creates a role scoped to the organization's Claude models and gives it two policies. The trust policy names the identity provider, which can be SAML, OIDC or AWS Identity Center. The permissions policy grants `bedrock-mantle:CreateInference`, and it does so only on the ARNs of the allowed models.